Two rules for entries in a Claude Code plugin marketplace are that no two may have the same `name` and that a source path must be relative to the marketplace root with no `..` segments. Breaking either one is an error, not a warning, in `claude plugin validate`. A repeated name yields `Duplicate plugin name "<name>" found in marketplace`, while a `..` segment yields `Path contains "..": <path>` under `plugins[N].source`.